Inkbox, a Claude marketplace connector through which an AI assistant maintains a contact book, lists nine contact tools:

```
inkbox_contact_create
inkbox_contact_delete
inkbox_contact_get
inkbox_contact_lookup
inkbox_contact_rules_list
inkbox_contact_update
inkbox_contacts_list
inkbox_contacts_vcard_export
inkbox_contacts_vcard_import
```

The last two handle export and import of contacts in the vCard format. Like every Inkbox action, these tools are scoped to the data of the single identity that the user chooses when connecting.